Starting a Zoom meeting as its host from an Android app depends on two items that the backend resolves: a role-aware signature and the host token, `ZAK`. With those resolved, the app runs the start flow and explicitly validates any host privilege errors. These are steps one and two under "Start (host)" in the Android Join/Start Pattern, part of the Meeting SDK skill in the Zoom plugin from anthropics/knowledge-work-plugins.